While testing a book club's React Native app, a QA engineer named Fatima taps the button that enters a Zoom meeting and sees a bare number in the log. She expected a message in words and asks the developer whether something is broken.

A number is the documented result. The `zoom-meeting-sdk-react-native` skill, part of the partner-built Zoom plugin in Anthropic's repository anthropics/knowledge-work-plugins, notes that two calls in the `@zoom/meetingsdk-react-native` wrapper return numeric status/error codes:

```
joinMeeting(config)
startMeeting(config)
```

The codes come from the native layer, meaning the iOS/Android Meeting SDK that the JS wrapper reaches through a native bridge. Since a returned number can be a status or an error, the app has to interpret it. For background, the skill offers `references/wrapper-api.md`, `references/native-bridge-notes.md` on behavior differences and gotchas, and `troubleshooting/common-issues.md`.